**Why a pull request build might have no setup script or variables**

An Anthropic-hosted environment with no setup script and no environment variables is what PR Steward gets when three things are unset: its **Default environment** on the **Claude Ship** page, the repository's own **Environment** override, and the Claude organization's default environment. Should the organization have a default, PR Steward can use that one while the first two remain empty. A self-hosted default is the exception, because it, or another environment, must be picked under **Where it runs**. PR Steward is the feature that commits fixes to pull requests for review feedback, failing checks, and merge conflicts.